**MCP Inspector version 2 and its Node.js requirement**

Version 2 of the MCP Inspector is what the `mcp dev` command now starts. The inspector is the browser-based tool in the Python SDK for the Model Context Protocol (MCP) that tests and debugs MCP servers. Version 2 needs Node.js 22.19 or later, so that runtime has to be available even though the server itself is written in Python.

```bash
mcp dev mcp_server.py
```